**Worked example: a purchasing issue in Infor M3, handled with the Infor plugin for Claude**

Suppose a planner at a company that runs Infor M3 learns of a problem with a purchase and wants to know what else it touches. The planner has added the Infor plugin, which appears on the Claude marketplace at claude.com/marketplace/plugins/infor and links Claude to Infor CloudSuites, with M3 as the first system. The steps below follow what Infor's marketplace listing says the plugin does.

**Step 1: trace the effect.** The planner asks Claude which orders the purchasing problem affects. According to the listing, the plugin is for tracing how a purchasing or production issue affects customer orders and other dependent orders, so a problem in production could be the starting point just as well.

**Step 2: choose a correction.** Once the affected orders are known, the work continues in the system itself. The listing names four corrective actions: create orders, release purchase orders, confirm shipments and adjust inventory. This planner might ask Claude to release a purchase order, or to adjust inventory.

**Step 3: keep the limit in mind.** The listing states that live answers and actions on orders, inventory, production and finance all happen within the user's own Infor permissions. Both the tracing in step 1 and the correction in step 2 are bounded by the planner's own permissions.

The listing frames this whole capability as unlocking Claude for Infor apps with Velocity Suite.